**Two of my notes on Claude Platform point to `/v1/files`: one says "upload", the other says "see what the Managed Agents session produced". Did I copy one of them wrong?**

Both notes are right, because `https://api.anthropic.com/v1/files` does both jobs. A `POST` with cURL's `-F` form flag uploads a local file, and a `GET` with `scope_id` lists the files of a Managed Agents session.

```bash
# Upload
curl -X POST https://api.anthropic.com/v1/files \
  -H "x-api-key: $ANTHROPIC_API_KEY" \
  -H "anthropic-version: 2026-10-21" \
  -F "file=@path/to/file.txt"

# List a session's files
curl "https://api.anthropic.com/v1/files?scope_id=$SESSION_ID" \
  -H "x-api-key: $ANTHROPIC_API_KEY" \
  -H "anthropic-version: 2026-10-21" \
  -H "anthropic-beta: managed-agents-2026-04-01"
```

One header separates these cURL calls: the listing sends `anthropic-beta: managed-agents-2026-04-01`, while the upload goes without it.